**Interrupted turns are neither `OK` nor `ERROR`**

If an application sends `user.interrupt` to a Managed Agents session and that ends the agent's turn, the turn's OpenTelemetry span is marked neither as completed nor as failed. A turn cut short by a new message, before the agent's final response, is treated the same way. In both situations the Claude API leaves the status unset on the `anthropic.session.turn` span.